**I spent a while going back and forth with Claude until an NDA review matched our standards. Will I need to repeat all those corrections with the next NDA?**

Save the process as a skill. In Claude, a skill encodes a workflow so you can run similar tasks later using the same process. After you have reviewed an NDA against your playbook, meaning your team's standard positions, and followed up to adjust or correct the result, ask Claude in that chat to turn the process into a skill. Claude can then apply the same steps to the next NDA. If skills are off for you, keep your first message and reuse it instead.